**Using `/memory` to verify that `AGENTS.md` was read**

The `/memory` command in Claude Code lists memory file locations, and that list shows whether Claude read a repository's `AGENTS.md` instruction file: run the command and look for the file's path. This check depends on the version. Before v2.1.280, neither `/memory` nor `/context` listed an `AGENTS.md` that Claude read directly. On those older versions, ask Claude what its project instructions say.